**Q: We run batch workers on a Kubernetes cluster, and I don't want their Claude calls tied to any one engineer. What's the right setup?**

Use Workload Identity Federation (WIF), the Claude API authentication method for code in CI or on a server or cluster that has an identity provider. An identity provider is a service that gives your workload a signed token saying what it is; Kubernetes, GitHub Actions, AWS, and Google Cloud all do this.

With WIF, your workers act as a service account, a named identity in your organization that isn't a person. Access is scoped to one workspace and uses short-lived tokens. An organization admin sets up WIF in the Claude Console. A host that gives your code no such token needs a Developer API key instead.